**Aliases, separate identities, and account count**

Someone who types an email alias when signing in to Claude for Government does not end up with two accounts. A distinct identity held in the identity provider, with an email address of its own, does get an account of its own once a routing rule (a tenant rule that assigns people to an organization) places it. The difference follows from how single sign-on works there: the provider's returned identity decides who the person is, and the typed address does not.